A freelance developer named Tomasz has two TypeScript contracts open in the same week. The first client, a travel startup, wants to call Claude straight at Anthropic's own address. The second, a furniture retailer, wants every model call to pass through its AWS setup. Tomasz sees two Anthropic packages with similar names on npm and wonders whether they are interchangeable.

They serve different routes to Claude. The `@anthropic-ai/sdk` package is for the direct Claude API at api.anthropic.com, so it fits the travel startup. The `@anthropic-ai/bedrock-sdk` package, called the Anthropic SDK for AWS Bedrock, reaches the Claude API through AWS Bedrock, so it fits the retailer. For the retailer's project he runs:

```sh
npm install @anthropic-ai/bedrock-sdk
```

The deciding question for Tomasz is where the requests go: api.anthropic.com means `@anthropic-ai/sdk`, and AWS Bedrock means `@anthropic-ai/bedrock-sdk`.